Before Claude summarizes a web article as JSON, the page's paragraphs can be gathered into one string. In Python this takes three steps: fetch the address stored in `url`, parse the response text as HTML, and join all paragraph elements with a space between them.

```python
import requests
from bs4 import BeautifulSoup

response = requests.get(url, timeout=30)
soup = BeautifulSoup(response.text, "html.parser")
article = " ".join([p.text for p in soup.find_all("p")])
```

That is how the article summarization example in the April 2024 Claude Cookbook recipe on JSON extraction with tool use prepares its input, using `requests.get` and `BeautifulSoup`.